**Is any investment firm running real money on trading signals that AI came up with, or is it all still demos?**

Man Group is one such firm, according to the description of the Code with Claude London session "Building signals that trade themselves," presented by Tushara Fernando. The description stated that Man Group had trading signals in production at that time, running real capital, that were "researched, backtested, and proposed by AI." By that account AI handled three stages of the work: it did the research, it ran the backtests, and it proposed the signals. The description credits a governed skills framework and a core data layer, used with Claude Code, for making this possible inside a regulated investment firm.